A vault file for `ant apply` is a YAML file in `vaults/` that declares a Claude API vault. It has only two possible fields: `display_name` and, optionally, `metadata`. Vault files need `ant` CLI version 1.34.0 or later. A vault has no text field for Markdown prose to fill, so the command refuses a vault Markdown file that contains prose.